**Q: I maintain automation on my team at Anthropic. Pushing directly to the public claude-code-playground seems off limits, but could a nightly bot just open a pull request there for a human to approve?**

That is ruled out as well. The instruction for Anthropic staff in the CONTRIBUTING.md of anthropics/claude-code-playground reads: "Do not add CI jobs, bots, webhooks, hooks or scheduled tasks that push to, or open pull requests against, the public repository." A nightly bot is both a bot and a scheduled task, and opening pull requests is named alongside pushing. Publishing is manual instead: a maintainer exports from a clean checkout of the private `main`, reviews the full diff, and commits and pushes by hand.